**How fast is Windows-MCP between one action and the next? I was guessing several seconds.**

The stated figure is under one second. The Claude marketplace listing for Windows-MCP, an MCP server that lets agents operate the Windows operating system, puts typical latency between actions at `0.2` to `0.9` seconds, under the heading "Real-Time Interaction". That range is described as typical, and it comes with three conditions. It depends on the load on the system, on which applications are active, and on the inference speed of the large language model (LLM) in use.